**Is activity polling enough by itself?**

*Once my `order_by=updated_at` poll is running against the Compliance API, I can retire the full listing of remote sessions, can't I? It should pick up archived and deleted ones too.*

Keep the full listing. On `GET /v1/compliance/apps/sessions/remote` (Claude Enterprise), `updated_at` reflects transcript activity. Neither a status change nor a deletion moves it forward, so the poll says nothing about either.

There's a second blind spot. Rarely, a session's activity time gets recorded late or never, and the poll then skips that activity without raising an error.

Periodically list all sessions in the default `created_at` order as well. Retrieving a transcript from `GET /v1/compliance/apps/sessions/remote/{session_id}/messages` doesn't rely on the recorded activity time, so a late or missing timestamp doesn't affect that fetch.